After rewriting a shipping-rate calculator so that it takes weights in kilograms, a developer notices that the Claude-powered checkout helper still sends pounds. He had assumed the model would pick up the change from the new function.

With a user-defined tool in the Claude API, Claude never receives the implementation. Only two things reach it: the schema that the developer provided, and the result that the application returned in a `tool_result` block. The function body and any edits to it stay on the application's side.

The fix is therefore to update the schema sent in the `tools` array so that it reflects kilograms. Anything Claude should learn from a run, such as the rate that was calculated, has to appear in the returned result.